An individual subscriber whose company switches to a shared Claude plan should expect a wait before the team's Claude API credit can be claimed. The personal link to a Claude Console organization does not carry over, and the new plan must be active for seven days first. After that, an Owner or Primary Owner of the team claims the credits. This sequence applies to monthly API credits whenever a person moves from Max or Ultra to a Team plan.